**What the first number of an `anthropic-ai/sdk` release decides**

`anthropic-ai/sdk`, the Anthropic PHP SDK, links its major version to a Claude API version. Every request to the Claude API runs under some API version, and the SDK uses the one that was current on the day its own major version came out. The first digit of the installed release therefore tells you which API version your PHP requests carry. Release 1.0.0 is the earliest one that sends requests under `2026-10-21`.